**Lost request bodies, missing credentials and failed model discovery**

Inference requests from Claude Code can reach a gateway without their body or without their credential header when the address they were sent to only points onward to another one. Model discovery, which fills the model picker from the gateway, fails in the same setup. It does so to keep the credential from leaking to whatever target the request is bounced to. The shared cause is a redirect, and an LLM gateway for Claude Code should not be served behind one.